CData Connect AI, which its Claude marketplace listing describes as connecting Claude to 350+ enterprise data sources, makes two claims there about getting started. The first concerns time: any data source can be set up in minutes. The second concerns cost: users can get started free. The listing puts both in one line, "Set up any source in minutes and get started free."